An HR systems analyst, Fatima, is designing a spreadsheet to record details about people invited to her company's organization. Before choosing columns she wants to know what information comes back when one invitation is looked up.

The lookup is Get Invite in the Claude API's beta organization API, `GET /v1/organizations/invites/{invite_id}`. Its example 200 response contains ten fields: `id`, `accepted_at`, `created_by`, `email`, `expires_at`, `invited_at`, `rbac_group_ids`, `role`, `status` and `type`.

Eight of them are plain strings in the example and fit in a single cell. Two need more thought: `created_by` is a nested object with its own `type` and `user_id`, and `rbac_group_ids` is an array. Fatima can plan her columns from this example of the `BetaOrganizationInvite` object that the endpoint returns.